**`tags` on a Compliance API local session**

`tags` is a map on the Claude Compliance API local session object, with each tag key's text mapped to its value's text. It holds the tags that the session's latest retained inference call was sent with, so a tag change shows after the session's next call. The map is empty when that latest call had no tags, such as a call made in a project, or when the organization's tags aren't served.